**Questions and answers about the tools behind Vapi's Composer**

Composer is the Claude-powered AI agent on Vapi, an enterprise platform for voice agents. The answers below follow Claude's case study of the company.

*How many tools does Composer have?*
Its catalog holds 100+ tools, and it runs on more than 10 skills. The catalog reaches beyond agent setup.

*Do all those definitions sit in context at once?*
They do not. Claude uses tool search to reach the catalog instead of loading every definition upfront, so each turn brings in only the tools relevant to it.

*What can it do in a chat thread?*
It can provision a new phone number, analyze a transcript, simulate a proposed change, search the web to complete a prompt that lacks details, or compute fleet-wide metrics like p95 latency.

*Does it call one tool at a time or many?*
Dev Seth, Vapi's Manager, Product Engineering, said Composer often "chains a dozen of them in the right order, and tunes an assistant's settings across many interdependent configs." In his account, Claude's accuracy lead over the other models Vapi tested widened with chain length and tool specialization, and Claude got the full chain right far more often. The case study gives no model version for this claim.

*How did Vapi's own staff use it?*
Solutions engineers stood up customer-specific demo agents in real time during prospect calls. When a customer flagged a configuration option that was exposed in the API but lacked a UI surface, a team member asked Composer to make the change, and it did so through the underlying API without waiting for a UI to ship.

*Can it debug a bad call?*
Composer can read call transcripts, work out why a call went wrong, and suggest or apply a fix, which reportedly turned hours of debugging into minutes.